Anselm asks a model for a plan of subtasks and gets free-form prose that his code cannot split into separate jobs. He needs output that a program can turn into a list.

The Claude Cookbook recipe on the orchestrator-workers pattern (December 19, 2024) has its planning LLM, the orchestrator, answer in XML, which it calls a reliable and language-model-friendly format:

```xml
<task>
<type>formal</type>
<description>Write a precise, technical version.</description>
</task>
```

The recipe's Python function `parse_tasks()` reads the XML line by line and turns each `<task>` block into a dictionary with `type` and `description` keys. The closing tag triggers two checks:

```python
elif line.startswith("</task>"):
    if "description" in current_task:
        if "type" not in current_task:
            current_task["type"] = "default"
        tasks.append(current_task)
```

A task with no description is dropped, and a task with no type is labeled `"default"`.